Claude's thinking feature, in which Claude reasons before answering, is stable on the Claude API, Amazon Bedrock, Amazon Bedrock (bedrock-runtime), Claude Platform on AWS, Claude Models on Google Cloud (Anthropic managed), Claude Models on Google Cloud (Google managed), and Microsoft Foundry. Thinking is also eligible for ZDR (zero data retention), with restrictions that apply to Covered Models.